**Four wrong assumptions about what a message thread remembers**

Message threads are in beta on the Claude API and need the `message-threads-2026-08-12` beta header on every request. A create request (`"thread": {"type": "create"}`) stores the conversation, and continue requests add new messages to it. It is easy to overestimate what gets stored.

*"The thread keeps my settings, so I can drop them."* It keeps `system` and `tools`. A second group, the fixed fields, has to be sent again on each request with the create request's values: `model`, `tool_choice`, `thinking`, `context_management`, `output_config`, `mcp_servers` (except each server's authorization token), the `skills` in `container`, and the top-level `cache_control`. The set of betas in the `anthropic-beta` header is fixed as well, so turning one more beta on, or one off, returns a 400 error with the code `thread_fingerprint_mismatch`.

*"My MCP connection is saved."* MCP server URLs, MCP authorization tokens and the container `id` are never stored. Any request that uses `mcp_servers` or `container` has to include it. The token may differ from one request to the next, so replacing it needs no new thread.

*"All `cache_control` markers work alike."* A breakpoint on `system` or `tools` travels once, with those fields, on the create request. The top-level `cache_control` is repeated unchanged on every request. It also caches nothing until the full conversation, counted together with `system` and `tools`, reaches the minimum cacheable length, so early short turns may show no caching.

*"I can add fallback only for the important turns."* With server-side fallback, the `fallbacks` field is all or nothing within a thread. Either each request carries it, or no request does.